**Self-check quiz: server-side fallback charges**

These questions cover server-side fallback, the beta feature that retries a refused request on another model. It runs on the Claude API and on Claude Models on Google Cloud (Anthropic managed).

**1. Which models support it?**
Ten do. The Fable models are `claude-fable-5-2`, `claude-fable-5-1` and `claude-fable-5`. The Mythos models are `claude-mythos-5-2` and `claude-mythos-5-1`. The Opus models are `claude-opus-5-6`, `claude-opus-5-5` and `claude-opus-5`. The Sonnet models are `claude-sonnet-5-6` and `claude-sonnet-5-5`.

**2. In a non-streaming call, `claude-sonnet-5-6` writes several paragraphs, declines, and a fallback model answers. The response leaves those paragraphs out. Are they billed?**
Yes. An attempt that declines partway through its output is billed, and output omitted from a non-streaming response is part of that bill. The fallback model's attempt is billed too, because it answered.

**3. The same thing happens in a stream. Where is the first model's text counted?**
It is counted in two places: once among the output tokens of `claude-sonnet-5-6`, and a second time among the fallback model's input tokens.

**4. A fallback attempt runs in fast mode. Which rates apply?**
Fast mode pricing applies to that attempt.

**5. How does a developer make one fallback model run at ordinary rates?**
The developer sets `speed` to `null` on that model's entry in the `fallbacks` field. The attempt then uses standard speed and standard prices.

**6. True or false: a model that refuses costs nothing.**
False. A refusal after some output is always billed, and a refusal before any output is billed when it falls in one of the billed categories.